**Shopify in the report-builder skill**

Shopify supplies orders, SKU-level revenue, variant performance, fulfillment status and refunds to the report-builder skill in Anthropic's small-business plugin. The skill regards it as the best place to get anything grouped by product. It has one noted gap: cost of goods sold (COGS) usually is not in Shopify, so margin metrics need QuickBooks or an uploaded cost file.